An agency asking where its conversations with Claude are kept and where the model runs gets two answers from Anthropic. The history of conversations stays on the device the agency manages, stored locally, while model inference happens within an environment that holds FedRAMP High authorization. New capabilities, Anthropic states, reach agencies on the cadence its commercial users receive them. This arrangement describes Claude for Government Desktop as announced on July 7, 2026.